An explicit `cache_control` breakpoint on the system block marks a shared system prompt for prompt caching on the Claude API. The Claude Cookbook guide "Cost Optimization on the Claude API" (August 9, 2026) added one to a claims-adjudication agent running Sonnet at medium effort with automatic caching already on. Cost per task fell from about $0.050 to about $0.022, and both trials still passed 10 of 10 claims. No other lever added to that interactive loop improved the cost-quality frontier at the 10/10 bar. In Python SDK request parameters, the breakpoint looks like this:

```python
"system": [
    {
        "type": "text",
        "text": SYSTEM_PROMPT,
        "cache_control": {"type": "ephemeral"},
    }
],
```